**Running the agent after leaving `Runner.run`**

Python code on the OpenAI Agents SDK sends a message to an agent like this, where `expense_agent` is an `Agent` and `msg` is the user's text:

```python
result = await Runner.run(expense_agent, msg)
```

After migration to the Claude Agent SDK, that job belongs to the `ClaudeSDKClient` context manager, which is the direct counterpart. A stateless option exists in the same SDK as well, the `query()` function.